**My SSH session in Claude Desktop says "Couldn't start Claude Code" and gives me a command to run. What am I supposed to do with it?**

Run it on the host, the remote machine that your SSH remote session connects to. In Claude Desktop 20.12914.0 or later, the card `Couldn't start Claude Code on <host>` appears when the host has no AWS or Google sign-in that fits. Claude Code on the host needs an inference credential that works there, so the card tells you how to supply one: it names either the command to run on the host or the place to put the Google credentials file. Do what the card names, then go back to Claude Desktop and select **Try again**.